# A conversation about turns and requests

*Two engineers are looking at an agent built on the Claude Messages API with the beta advisor tool (header `advisor-tool-2026-03-01`), which lets the executor model consult an advisor model while it works.*

**Rin:** We define the tool with just `type`, `name` and `model`. What stops the executor from consulting over and over?

**Omar:** No cap from us. With that definition `max_uses` is unlimited, `max_tokens` is whatever the advisor model's output cap is, and `caching` is `null`, so the advisor's transcript isn't cached.

**Rin:** Suppose I set `max_uses` to 1. Is that one call for the conversation?

**Omar:** One per turn.

**Rin:** And a turn is one HTTP request?

**Omar:** Not necessarily. Two kinds of request extend the current turn: one that resumes after `pause_turn`, and one whose last message holds nothing except `tool_result` blocks. Our loop runs a tool and posts back only the result, so it stays in the same turn. A consultation from an earlier request in that turn has already used the allowance.

**Rin:** What does the second attempt get?

**Omar:** An `advisor_tool_result` whose content is an error:

```json
{"type": "advisor_tool_result_error", "error_code": "max_uses_exceeded"}
```

The executor keeps going with no further advice, and the request itself doesn't fail.

**Rin:** So I can rely on at most one call per turn.

**Omar:** Unless we adopt Resumable Messages, which are in beta. When a turn is resumed with a resumption token, `max_uses` is applied to each request separately, and the turn's total can end up above the number you set.